**The three steps of compaction**

Compaction, which frees room when Claude's context window nears its size limit, runs in three steps:

1. The app notices. It withholds the user's next turn instead of sending a request that might overload the context window.
2. Claude summarizes. It receives the conversation so far with a prompt asking for a summary of everything that has happened.
3. The conversation continues. The summary replaces the conversation history, and the withheld query is passed to Claude for a response.